Hana's project ignores the whole `vendor/` directory, and several `config.json` files inside it are needed at run time. She listed `**/config.json` in `.worktreeinclude`, the file that tells Claude Code which gitignored files to copy into a new worktree (a separate checkout), yet none arrived.

Patterns beginning with `**/` have a special rule for directories that are gitignored as a whole. Claude Code copies files out of such a directory only when the directory itself matches the pattern, or when the first name after `**/` is one of the names in the directory's path. Versions before v2.1.239 accepted only the first condition.

For `**/.claude/skills/*.md`, the first name is `.claude`, so files come out of an ignored `.claude/`. In Hana's pattern that name is `config.json`, which isn't in the path of `vendor/`. She names the directory instead:

```text
vendor/**/config.json
```